It is the end of the month, and Farid, an account manager at a small agency, has a client call in an hour. He needs last month's Google results along with something useful to suggest for the next round.

In the Adspirer plugin from the Claude marketplace, the `/campaign-performance` command pulls performance metrics together with strategic recommendations. The example Adspirer gives names a platform and a time period after the command:

```
/campaign-performance google_ads last 30 days
```

Here `google_ads` is the platform and `last 30 days` is the period. The command works across any connected platform, meaning an advertising account linked through the user's Adspirer account. Adspirer manages Google Ads, Meta Ads, TikTok Ads and LinkedIn Ads. Farid gets both the numbers and the recommendations from the one command.